**`pyproject.toml` rules for the Python lockfile form**

`pyproject.toml` must omit several things when a Verified organization pins Python packages with `uv run` and `uv.lock` for the Claude plugin directory: `[build-system]` and `[tool]` tables, the `dynamic` field, and URL or path dependencies. The script leaves out the `# /// script` block. Other package files have to be removed as well, such as `.python-version`, `.venv`, `requirements.txt`, `setup.py`, or a `Dockerfile`.